**Q: My Zoom Video SDK app for Linux gets no audio at all inside Docker. Am I right that I should switch from system audio to the SDK's virtual devices?**

Yes. For the issue "No audio in Docker," the Zoom plugin's Linux PulseAudio guide (part of the video-sdk skill in anthropics/knowledge-work-plugins) gives exactly that solution: use virtual audio devices in the SDK instead of system audio. The guide shows those devices being set on the session context in C++:

```cpp
session_context.virtualAudioSpeaker = new VirtualSpeaker();
session_context.virtualAudioMic = new VirtualMic();
```

It also describes this SDK-level speaker and mic as the better approach for Docker or headless environments generally.